The `/create-docker-mcp-tunnel` command in Anthropic's mcp-tunnels plugin works through eight steps in order:

1. Preflight
2. Create the tunnel
3. Generate certificates
4. Register the CA (certificate authority)
5. Set up the upstream MCP server
6. Write the proxy config and Compose file
7. Start and verify the stack
8. Call the server from Claude

The result is an Anthropic MCP tunnel that lets Claude reach an MCP server in a private network.